Browser sign-in is not the only way to give the `ant` CLI access to the Claude API. Someone who prefers a key over `ant auth login` can open https://platform.claude.com/keys/api-keys in the Claude Console, get a key of the form `sk-ant-api03-...`, and place it in the shell environment. The variable that `ant` looks at for this purpose is named `ANTHROPIC_API_KEY`.